An analyst at an insurance firm has to sort incoming messages into categories. The rules for choosing a category are tangled, and she has only a small set of labeled examples. She wants a worked tutorial she can follow.

Anthropic's claude-cookbooks repository on GitHub has one under `capabilities/classification`, titled "Classification with Claude". It teaches how to use Claude for classification tasks, especially in scenarios with complex business rules and limited training data, which matches her situation.

The folder holds three things:

- `guide.ipynb`, the main tutorial notebook
- `data/`, the data files for examples and testing
- `evaluation/`, evaluation scripts that use Promptfoo, a tool that runs prompts against a model and tests the responses

She starts with `guide.ipynb`, and when she wants to measure results she follows the instructions in `evaluation/README.md`.